**Q: If a figure is already well known within a forecasting project, can a Clinical Trial Forecast report just cite it as project knowledge?**

No. The style guide of Anthropic's Clinical Trial Forecast skill, in the `anthropics/life-sciences` repository, states: "Never launder a number through 'project knowledge': carry the original primary citation forward." The citation to the primary source stays attached wherever the figure is reused. The guide pairs this with two further rules about numbers. Conditions travel with numbers, so a number never appears alone. Numbers also carry their unit and their timepoint, which tells the reader what was measured and when.